Skipping the amount during approval leaves whatever limit already exists in place. For a live app, a cap the customer previously saved for it continues to apply, and a customer who never saved one falls back to their default cap. An app that isn't live yet follows different rules. The skip option on the Linked billing approval page (a Claude API beta) is **Continue without a limit**, which the person must confirm. To save a new cap, they fill the initially empty field with a whole US dollar amount.